Picture a Claude Haiku 4.5 application whose owners tested Claude Sonnet 5.6 at `low` effort, added a prompt asking it to think less, and still found replies too slow. Their remaining option is Claude Sonnet 5.5 without thinking. The familiar `"disabled"` type is the wrong value to carry over, because Claude Sonnet 5.5 switches thinking off through a different type. The same holds for code arriving from Claude Haiku 5.5 or from Claude Sonnet 5, 4.6, 4.5 or 4. In a Python Messages API call to `claude-sonnet-5-5`, the argument to send is:

```python
thinking={"type": "between_tools"}
```